`stats` in a Managed Agents session object (beta Claude API) holds timing statistics in two optional numbers. `active_seconds` is the cumulative time, in seconds, spent in `running` status, with idle time excluded; it sums each thread's own active time, unlike `usage.active_seconds`, which counts overlapping activity from concurrent threads once. `duration_seconds` is the time elapsed since the session was created, and for a terminated session it is frozen at the final update.